Halting the work of a dynamic workflow in a Claude Managed Agents session (beta) goes through the agent: the client asks it to stop the run. Targeting an individual thread of the run isn't possible, as those threads accept neither client input nor an interrupt by ID. Observation is open, though, with listing, reading and streaming working as they do for other child threads. The server creates these threads on the workflow's demand, and they have no special type: their `type` is `session_thread`.